A Linear issue that shows "Thinking…" and then nothing more has three listed explanations in the setup guide for the Linear × Claude Managed Agents bridge. First, Anthropic's POST to `/managed-agents/webhook` may never come, because the Anthropic workspace is mismatched or the endpoint wasn't saved. Second, it may come and be answered with 401, since the signing keys differ. Third, a `could not post to linear=…` message may be logged with its cause, most often an absent `.linear-tokens.json` entry; reinstalling at `/oauth/authorize` resolves that. Running `curl localhost:4040/api/requests/http` shows the incoming requests in ngrok's request log.